**Q: `$.store` in Claude Code mods: what is it on disk, and can I only save strings?**

It's a key-value store kept as a JSON file that belongs to your plugin, located under `~/.claude/plugins/store/`. You aren't limited to strings, because `$.store.set(key, value)` accepts any JSON value, including an array of notes or a number:

```javascript
await $.store.set('notes', notes)
const count = (await $.store.get('count')) ?? 0
```

`$.store.get(key)` resolves to the saved value, or to `undefined` when there is none for that key, which is why the second line falls back to `0`.